A single-document check in Claude Tag reviews one file against one checklist. Name both in a Slack message in the channel where the review is happening:

```text
@Claude review the launch announcement doc against the review checklist, and post one finding per item: met, not met, or unclear, plus the section you based each call on.
```

Claude posts one finding for each checklist item. The request for the section keeps every finding checkable, because you can open the passage Claude read. The channel needs a Knowledge and docs connection holding both files.